**I always treated the description on a custom Claude skill as a label for humans, so I keep it to a couple of vague words. Does it really matter what goes there?**

It matters a great deal, because Claude relies on it. A specific description tells Claude when to invoke your skill, so write it clearly and state the situations the skill is for. "Formatting help" gives Claude little to work with, while "Apply our brand guidelines when creating presentations" names the task.

The description is also worth checking whenever Claude isn't using a skill. Confirm the skill is toggled on in your skills list, then make sure the description field clearly explains when it should be used.